**Recognizing the block that points to a file**

Henrik analyzes rainfall data for a water utility. His application works with bash code execution through the Claude Messages API, and he is writing type definitions for the output block that identifies a file. He has found two similar names and wonders whether he needs two different shapes.

One shape covers both. `BashCodeExecutionOutputBlock` and its request counterpart, `BashCodeExecutionOutputBlockParam`, each have the same two fields:

```
type: "bash_code_execution_output"
file_id: string
```

The `type` field is always the string `"bash_code_execution_output"`, which is how Henrik's code can tell this block from others. On `BashCodeExecutionOutputBlock`, that string is also the field's default. The `file_id` field is a string in both objects. Henrik can therefore read `type` and `file_id` from the block and write those same two fields when he builds the `Param` version for a request.